Guessing at ranking fixes is one way to respond to a specific AEO or Google AI Overview visibility problem. Another is to prioritize it as an eligibility, relevance, accuracy, measurement or business-outcome investigation. The second approach is what Automations.app's listing describes for `aio-diagnosis-triage`, which ships in its AEO & AI Overview Optimizer plugin on the Claude marketplace.